The External Researcher Access Program is the route Anthropic named for researchers who want to keep using Claude Sonnet 4 and Claude Opus 4 after retirement. In its notice of June 15, 2026, Anthropic said researchers could ask for continued access to the two models through this program. That notice also stated that requests to both models on the Claude API return an error.